**An agent's MCP server that never loads**

If an MCP server defined inside an agent file is absent from a Claude Code session and its header script was never executed, check folder trust. For agent files under a project's `.claude/agents/` directory, the project itself must be trusted; for agent files from an `--add-dir` directory, that directory must be. Project `.mcp.json` servers connect with static headers while untrusted, but an inline server from such an agent file is not loaded whatsoever, so there is no connection for its `headersHelper` to serve.